On Microsoft Foundry, getting fast mode from Claude Fable 5.2 is a matter of choosing a deployment. Requests omit the `speed` parameter and target `claude-fable-5-2-fast`, a model ID available for deployments hosted on Anthropic. Google Cloud uses the parameter instead. The Anthropic managed and the Google managed versions of Claude Models on Google Cloud each accept `speed: "fast"` for Claude Fable 5.2, with the Google managed version priced by Google Cloud.